**Got `workflow_run.status_idle`. Which field has the pause reason?**

No field has it. In a Claude Managed Agents multiagent session (beta), `workflow_run.status_idle` carries the `workflow_run_id` and tells you that the dynamic workflow run was paused. The paused state is named `idle`. The event doesn't say why.

Reaching the session budget, the spending cap set when the session is created, is one cause. Runs paused by the budget resume when you raise or remove it. An idle run hasn't ended, since the last status event is always `workflow_run.status_ended`.

The event is also not a complete record of pauses: a pause that follows an interrupt might not send `workflow_run.status_idle` at all, so its absence doesn't prove that the run is still executing.